The last step after registering a new Agent SDK tool in the Python library of Anthropic's agent-sdk-workshop is turning it on for a particular breakout. The breakout needs the tool's category name, such as `"notifications"`, in its `config.py`, and it must then be run again for the tool to be available. The setting that holds those category names is `TOOL_CATEGORIES`, shown here enabling a newly created notifications category next to the knowledge tools:

```python
TOOL_CATEGORIES = ["knowledge", "notifications"]
```